Yuki, a lab coordinator, has just finished explaining her sample-logging routine to Claude and uploading her spreadsheet template. She wants to know what Claude is doing with all of it before she relies on the result.

She is creating a Claude skill through conversation, and she can open the steps Claude took to see part of the build. Among them, Claude loads a skill-creator skill, which it uses to follow best practices for a properly structured skill. Claude then creates a `SKILL.md` file, the instruction file that every skill needs. It organizes the materials Yuki provided, and it generates code for operations she described that need to happen consistently, such as a calculation she performs the same way each time. Finally, Claude packages everything into a skill file for her to save.